**Does a photo request fit the Image Enhancer plugin? A decision guide**

These questions help match a request to Image Enhancer, a plugin that appears in the Claude marketplace.

**What is wrong with the photo?** The plugin is described as handling photos that are blurry, noisy or old. A soft, out-of-focus snapshot, a grainy picture and an aged family portrait all fall within that description.

**Where is the photo kept?** Image Enhancer is listed as sharpening and restoring photos from the user's MegaScenes library. One of its two included components, the Megascenes Image Enhancer connector, connects to megascenes.com.

**What is the person asking for?** The other component is a skill called `image-enhancer`. It is meant for any occasion when someone wants such a photo enhanced, unblurred, restored or sharpened. "Unblur this picture of my grandparents" and "sharpen this noisy photo" both use verbs from that list.

**What form should the output take?** The `image-enhancer` skill hands over a finished file, delivered using Image Enhancer by MegaScenes. That suits a person who wants the improved photo itself.

**Which improvements matter?** The plugin's listing claims four: cleaner detail, less grain, restored faces and a higher resolution. These are the listing's own claims about the result.

A request for a sharper or restored version of a blurry, noisy or old photo in a MegaScenes library, returned as a finished file, matches what the connector and the skill together are described as covering.